A graduate student preparing a seminar talk is stuck on an apparent conflict: how can an AI provider watch for misuse of powerful models while offering the privacy of keeping no customer data? Anthropic's Enterprise Frontier Safeguards is aimed at that combination. "The enterprise guide to securing coding agents," dated November 23, 2026, described it as rolling out in phases and listed it among the ways Claude Code supports enterprise security expectations. According to Anthropic, it combines the privacy of zero data retention with state-of-the-art safeguards for detecting misuse across highly capable models. The guide says data can be encrypted with the customer's own keys and kept, for a limited time, in storage that the customer controls. On her slide, the student notes the phased rollout as of that date.